The link-review command of anthropics/claude-cookbooks, found at `.claude/commands/link-review.md`, opens its instructions with a limit on scope. Claude is told to review only the files explicitly listed in the prompt. The line is marked **IMPORTANT** and reads: "Only review the files explicitly listed in the prompt above. Do not search for or review additional files." The link checks that follow in the command apply to those specified changed files.